Ravi's team is building a Model Context Protocol (MCP) server, a service that provides context and capabilities to LLM applications, on top of a large document archive. Their backlog includes home-grown schemes for showing how far a job has gotten, stopping a job midway, and splitting long lists into chunks.

Before designing any of these, the team should look at the additional utilities in the MCP specification version 2026-07-28. There are seven:

- Progress tracking
- Cancellation
- Subscriptions
- Completion
- Pagination
- Caching
- Error reporting

Ravi's three backlog items line up with progress tracking, cancellation and pagination. Because these utilities belong to the specification, his team can follow the protocol's definitions instead of inventing private conventions, and the same goes for caching and error reporting when those come up.